**Is Anthropic's computer use tool still in beta?**

No. Anthropic announced in the claude.com changelog, under the title "Computer use tool is now generally available", that the computer use tool had left beta. The move to general availability came together with a new toolset version, which is named `computer_toolset_20260801`. That identifier refers to the generally available release, as distinct from the earlier beta versions of the tool. The changelog entry was filed for API accounts. Anthropic also said in it that the earlier beta versions remained available for integrations already built on them.